Five commands in Anthropic's employment-legal plugin, found in the claude-for-legal GitHub repository, draw on one common framework: /investigation-open, /investigation-add, /investigation-query, /investigation-memo and /investigation-summary. Each of them loads the same reference, the internal-investigation skill. That skill cannot be called on its own, because its frontmatter carries the setting `user-invocable: false`, so a user reaches it through those commands.